Suppose an application asks Claude many questions about the same diagram. Sending the diagram as base64 data each time repeats the same bytes, and encoding carries overhead of its own. A single upload avoids both: it returns a `file_id`, and subsequent messages point to the diagram through that ID. The service that provides this is the Files API. On Amazon Bedrock and the Google managed version of Claude Models on Google Cloud, images must still be sent as base64.